**Best uses and limits of appending the system prompt**

Appending the system prompt in Claude Code, done with the `append-system-prompt` flag, is best for specific coding standards, output formatting or domain-specific knowledge, according to Anthropic's June 18, 2026 article "Steering Claude Code." Anthropic also warns that the method has diminishing returns for adherence. Generally, the more instructions supplied this way, the less strictly Claude will follow them, particularly if any of them contradict one another.